**Why the most recently created machine stays attached in Claude Desktop**

Retiring the latest remote machine made through an item such as **Create Dev box** takes an extra step in Claude Desktop. That machine serves as the SSH connection for the `sshHostCommands` entry behind the item. Making one more machine gives the entry a newer one in its place, and taking the entry out of settings is the alternative. For an entry that came from an administrator, removal is something to request from that person.